**Q: What's the exact sequence for confirming zero data retention with Claude Opus 5.5 in Claude Code on Google Cloud's Agent Platform?**

Do these four steps in order on Agent Platform (formerly Vertex AI):

1. If the project has Cyber Verification Program access, check with your account team before touching either setting below.
2. Switch off both data sharing and **Enable advanced AI capabilities** in each location you use. This covers Opus 5.5 and every other model your sessions use, such as auto mode's classifier model.
3. Ask your Anthropic account team to confirm that zero data retention is in effect for all of those models.
4. Once they confirm, set the model to `claude-opus-5-5`.

Stay on that model until the account team confirms your project can use Claude Opus 5.6 with zero data retention.